**Running Claude Gateway without a load balancer or an own certificate**

Operators who want to avoid setting up a load balancer or providing a TLS certificate can do so with Claude Gateway on Cloud Run, because Google manages the certificate for the `run.app` URL. Corporate clients on premises still cannot reach that URL on the strength of the ingress setting alone. This arrangement is internal-only ingress, the default of the Claude Gateway Terraform module in anthropics/claude-code, under which `public_url` in `gateway.yaml` remains the `run.app` address.